`output_config={"effort": "xhigh"}` is how a call to `client.messages.create` in the Anthropic Python SDK selects an effort level. Effort sets how many tokens Claude spends on a response, and its value is a string. Anthropic's comparison example passes `"low"`, `"medium"`, `"high"`, `"xhigh"` and `"max"` in turn; a level that the chosen model lacks has to be removed from that list.

```python
response = client.messages.create(
    model="claude-opus-5-6",
    max_tokens=16000,
    output_config={"effort": "xhigh"},
    messages=[{"role": "user", "content": prompt}],
)
```